A release-tooling developer upgrades a dependency and the TypeScript build breaks on one line, where his script reads the commit attribution out of the agent's returned settings. The line compiled the day before.

The dependency is the Claude Agent SDK for TypeScript. Version 0.3.281 changed the `attribution` field of the `Settings` type to `boolean | {...}`, meaning it can be either a boolean or an object. Code that reads `attribution.commit` from returned settings therefore needs a type narrow, a check that tells the compiler which form it has:

```ts
const attribution = settings.attribution;
if (typeof attribution === 'object') {
  console.log(attribution.commit);
}
```

Here `settings` is a value of the `Settings` type. His script also has to decide what to do when `attribution` is a boolean, since there is no `commit` property to read in that case.